`owner` and the investigation fields in the claude-for-manufacturing plugin's quality register record may be null, and the Quality Register page has fixed wording for each case. A null `owner` reads *unassigned*, and the reader never fills it in. Null investigation fields, the ones `root-cause-capa` adds from the 8D (`eight_d_step`, `leading_cause`, `supplier_caused` and `effectiveness_check_due`), read *not yet investigated*.